Aiko runs Claude Code non-interactively with `-p` in a nightly job, and one answer came back strange. She wants to know what instructions accompanied that particular request and what text the model returned.

Detailed beta tracing in Claude Code's OpenTelemetry traces (beta) records this on the `claude_code.llm_request` span. Aiko sets `ENABLE_BETA_TRACING_DETAILED=1`, `BETA_TRACING_ENDPOINT` and `OTEL_LOG_USER_PROMPTS`. Her `-p` sessions need no allowlisting, unlike interactive CLI sessions.

Three attributes then answer her question. `system_reminders` contains the text of the system reminders found among the request's new messages. `system_prompt_preview` shows the first 500 characters of the complete system prompt sent with the request. `response.model_output` holds the text of the model's response.

Values beyond the content limit, 60 KB by default, are truncated, and these attributes aren't part of the stable span schema. Detailed tracing is for debugging only, so she should turn it off afterward.